# Filling in a service catalog entry for a self-hosted agent deployment

Many teams keep an internal catalog that describes each running service. This sample entry covers a Claude Managed Agents (beta) deployment in which an `ant` CLI worker serves a `self_hosted` environment, with a note explaining each field.

**Model: `claude-sonnet-5-6`.** The ID has to be one that Managed Agents supports. Alternatives include `claude-opus-5-6`, `claude-haiku-5-5`, `claude-fable-5-2` and `claude-mythos-5-2`. From the 4.x IDs, `claude-opus-4-8`, `claude-opus-4-7`, `claude-opus-4-6`, `claude-opus-4-5-20251101`, `claude-sonnet-4-6` and `claude-haiku-4-5-20251001` are supported.

**Log format: JSON.** The worker writes `text` unless told otherwise. This service feeds a structured log pipeline, so its start command includes the flag:

```bash
ant beta:worker poll --log-format json
```

**API endpoint: default.** The field exists because an operator can override the endpoint by setting `ANTHROPIC_BASE_URL` on the worker host. The variable is optional, and it is unset here.

**Inbound webhooks: yes, on a separate handler host.** That host has `ANTHROPIC_WEBHOOK_SIGNING_KEY` set by the operator, and the key is used to verify incoming webhook payloads.

**Stored state: session transcripts.** Managed Agents sessions are stateful resources. A transcript remains until you delete it, so the entry names the person responsible for cleanup.

**ZDR eligibility: not eligible.** ZDR stands for zero data retention. Managed Agents does not qualify, with a single exception for self-hosted Managed Agents under Legacy ZDR. This deployment is self-hosted but is not under Legacy ZDR, so the exception does not apply to it.